**Q: Which Claude models take `role: "system"` inside `messages[]`? I assume there's a beta header to turn on.**

There is no beta header for this. A mid-conversation system message, which is an operator instruction appended to `messages[]` in the Claude API, is supported on these models:

- **Opus:** Claude Opus 5, Claude Opus 5.6, Claude Opus 5.5 and Claude Opus 4.8
- **Fable:** Claude Fable 5, Claude Fable 5.1 and Claude Fable 5.2
- **Mythos:** Claude Mythos 5, Claude Mythos 5.1 and Claude Mythos 5.2
- **Sonnet:** Claude Sonnet 5.6 and Claude Sonnet 5.5
- **Haiku:** Claude Haiku 5.5

Claude Sonnet 5 is missing from the list because the feature isn't available there. Check the platform that you call as well as the model ID before sending one.